A reply from Claude on Google Cloud's Vertex AI can end because it ran into the length limit set in the request, because Claude concluded on its own by emitting an end-of-sequence token, or because a predefined stop phrase appeared. Claude tests for these situations every time it generates a token, to decide whether to continue. The three conditions are known as max tokens reached, natural ending, and stop sequence.